A team's identity provider may not appear among the ones Claude Platform lists, and that doesn't block it from billing customers through their own Claude organizations. Any provider that speaks OpenID Connect can be registered as a federation issuer. It then supplies the short-lived tokens with which the back end of a Linked billing (beta) app proves who it is, a mechanism named Workload Identity Federation.